An aquarium-servicing firm is writing its gateway's route allowlist. Each customer tank has a long-lived container of agent notes, and the developer must know every URL and method used to manage those containers.

In Claude Managed Agents (beta) these containers are memory stores, which persist across sessions, and six operations manage them:

```
POST   /v1/memory_stores                            CreateMemoryStore
GET    /v1/memory_stores                            ListMemoryStores
GET    /v1/memory_stores/{memory_store_id}          GetMemoryStore
POST   /v1/memory_stores/{memory_store_id}          UpdateMemoryStore
DELETE /v1/memory_stores/{memory_store_id}          DeleteMemoryStore
POST   /v1/memory_stores/{memory_store_id}/archive  ArchiveMemoryStore
```

Updating a store is a `POST` to the store's own URL, so the allowlist needs only `GET`, `POST` and `DELETE`. Archiving has its own `/archive` route and cannot be reversed. The gateway should forward `anthropic-beta: agent-memory-2026-07-22` on these routes and must not add `managed-agents-2026-04-01` alongside it, since a memory store request carrying both headers returns a 400.